**Q: I'm new to all this. I saw something called ClickFunnels in the Claude marketplace. What does it actually do?**

It is a connector, meaning a link between Claude and your ClickFunnels account. Once it is set up, you can work with your ClickFunnels business data by talking to Claude in ordinary conversation. The marketplace listing sums up its purpose this way: "Connect Claude to ClickFunnels to view, create, and update your funnels, contacts, courses, and store data." So Claude can show you what is already in the account, add new records, and change existing ones. What it can touch depends on the workspaces and read/write permissions you grant when you connect.